**When the Claude Code VS Code extension has no binary for your platform**

A build of the Claude Code extension for VS Code may not include a binary for the platform you run. The fix is to install `claude` separately and tell the extension to launch it. The option for choosing the launching executable, unset by default, is `claudeCode.claudeProcessWrapper`. Whatever executable you name there receives the bundled binary's path as argument one whenever a bundled binary is present.

```json
"claudeCode.claudeProcessWrapper": "/path/to/installed/claude"
```